**Changing the MCP charter template or the group rules**

A contributor who wants to alter the template that Model Context Protocol (MCP) working groups and interest groups use for their charters needs a Process SEP, where SEP stands for Specification Enhancement Proposal. The template is changed together with the rules set out in MCP's "Working Groups and Interest Groups". Its original adoption also came through a proposal of the SEP family, the one numbered SEP-2149.